A colleague sends Henrik, communications officer at a gardening charity, a captured answer from Google's AI Mode. It makes a claim about composting and links to the charity's guide beneath it. Henrik is not sure the guide says that at all.

He can check with `aio-attribution-verification`, a skill in the Automations.app AEO & AI Overview Optimizer plugin. The skill audits whether a captured AI Overview or AI Mode statement is actually supported by its linked evidence. It keeps four outcomes distinct: citation, mention, omission and inaccurate attribution. That separation matters for Henrik, because a link beside a sentence does not settle whether the guide backs the sentence. The audit starts from a captured statement, and the plugin's listing says it has no built-in network client, so Henrik brings the captured wording and the linked text with him.